**A one-command rename**

Kwame runs finance operations at a furniture retailer. One of the saved secrets that Claude Tag uses is labeled "test2", and colleagues keep asking what it is for. He would like to fix the label from his terminal.

That secret is a Bundle credential, which a Claude Tag Bundle holds for an outside service. The Claude API's beta Update Bundle Credential endpoint renames it with one curl command:

```bash
curl https://api.anthropic.com/v1/organizations/claude_tag/bundles/$BUNDLE_ID/credentials/$CREDENTIAL_ID \
    -H 'Content-Type: application/json' \
    -H 'anthropic-version: 2026-10-21' \
    -H 'anthropic-beta: experimental-claude-tag-2026-10-21' \
    -H "Authorization: Bearer $ANTHROPIC_API_KEY" \
    -d '{"display_name": "Internal billing API"}'
```

He sets `BUNDLE_ID` to the `capp_` identifier and `CREDENTIAL_ID` to the `apc_` identifier. The `-d` option makes curl send a POST, the method this endpoint uses. `display_name` is a single-line name of up to 255 characters. A credential whose `read_only` is true is changed in claude.ai instead.